A comprehensive due diligence checklist, tailored to a sector and including status tracking, is the output that one command in Anthropic's Claude for Financial Services repository (anthropics/financial-services) asks Claude to generate. The first step the command names is loading a skill, and the checklist is generated from there. Both the skill and the command carry the same name, `dd-checklist`, and the command is found in the repository's private-equity vertical plugin.